**How Claude Code knows when to read a file or search the web**

Deciding that a task calls for opening a file or looking something up online is a judgment Claude Code makes through semantic understanding. The same understanding guides what it does with the output that comes back. The capabilities being invoked here, file reading and web search among many others, are what Claude Code calls tools.